**A Claude Tag routine for early alert diagnosis**

A routine in Claude Tag is standing work that runs on a schedule or an event trigger. For alert watching, a routine can pair two things: a scheduled check of the dashboard against its last known state, and an investigation kicked off for any change it finds. Diagnosis therefore begins before anyone asks. The routine posts in Slack only when something changed, not on every check, and it needs the channel's Monitoring connection to read the dashboard.